The "deny batch inference" example policy for Claude Platform on AWS assumes SigV4 authentication and contains three Allow statements and one Deny. It permits real-time inference on workspaces, grants the account-wide and STS actions on `"*"`, and blocks batch processing.

```json
{
  "Version": "2012-10-17",
  "Statement": [
    {
      "Effect": "Allow",
      "Action": [
        "aws-external-anthropic:CreateInference",
        "aws-external-anthropic:CountTokens",
        "aws-external-anthropic:GetModel",
        "aws-external-anthropic:ListModels",
        "aws-external-anthropic:GetWorkspace"
      ],
      "Resource": "arn:aws:aws-external-anthropic:*:*:workspace/*"
    },
    {
      "Effect": "Allow",
      "Action": ["aws-external-anthropic:ListWorkspaces", "sts:TagGetWebIdentityToken"],
      "Resource": "*"
    },
    {
      "Effect": "Allow",
      "Action": "sts:GetWebIdentityToken",
      "Resource": "*",
      "Condition": {
        "ForAnyValue:StringEquals": {
          "sts:IdentityTokenAudience": [
            "https://api.anthropic.com",
            "https://platform.claude.com"
          ]
        },
        "StringEquals": {
          "aws:CalledViaLast": "aws-external-anthropic.amazonaws.com"
        }
      }
    },
    {
      "Effect": "Deny",
      "Action": [
        "aws-external-anthropic:CreateBatchInference",
        "aws-external-anthropic:GetBatchInference",
        "aws-external-anthropic:ListBatchInferences"
      ],
      "Resource": "*"
    }
  ]
}
```

A principal using an API key also needs `aws-external-anthropic:CallWithBearerToken` in the second statement.